A backend developer is writing a small wrapper so that his team's deployment tooling can manage what Claude may reach from Slack. He wants to put the base address and the headers in one shared place instead of repeating them in every script.

His tooling talks to the Claude Tag API, which is in beta and open to organizations on a Claude Enterprise plan. Requests about bundles, the collections of credentials and domain entries that get attached to Slack channels, go to `https://api.anthropic.com/v1/organizations/claude_tag/bundles` or a path under it. The POST requests that create or change bundles send four headers:

```bash
-H "content-type: application/json" \
-H "x-api-key: $ANTHROPIC_API_KEY" \
-H "anthropic-version: 2026-10-21" \
-H "anthropic-beta: experimental-claude-tag-2026-10-21"
```

`ANTHROPIC_API_KEY` holds the key that the organization's primary owner created with the `read:claude_tag` and `write:claude_tag` scopes.